Anthropic, written with no suffix, is the name of the core package of the Anthropic C# SDK. It lives in the anthropics/anthropic-sdk-csharp workspace next to six other packages whose names add a suffix after a dot: the providers Anthropic.Bedrock, Anthropic.Foundry, Anthropic.Vertex, Anthropic.Aws and Anthropic.GoogleCloud, and the MCP helper package Anthropic.Mcp. The Anthropic package has its own changelog, which records the release notes and version history of the core SDK.